Port 443 on `api.anthropic.com`, or a forward proxy in its place, is the connection that separates the two sets of egress rules an operator writes for the Claude Enterprise MCP tunnel Helm chart under default-deny egress. One group of pods requires it on top of DNS and the Kubernetes API server. The other group gets by with DNS and the Kubernetes API server alone. By their `app.kubernetes.io/component` label, the first group is `setup` and the second is `cert-renew`.